**What the model sees when a backend method raises**

A newly scaffolded shopping or merchant agent often has backend methods that are still stubs, and the commerce-builder plugin's `/scaffold-commerce-agent` command marks every such stub with a TODO. If a backend method raises during a tool call, the default outcome is that the executor's `unavailable_text` reaches the model. The exception is handled differently only when a mapping exists for it. In the anthropics/commerce-agents packages, that mapping lives in `domain_error` on `BaseToolExecutor`, found at this path:

```
commerce-common/commerce_common/execution.py
```